Seven tools handle searching when Claude works with patent and IP-legal material through this marketplace connector. Six begin with the word "search": `searchAssignees`, `searchCaseLaw`, `searchGermanCaseLaw`, `searchNpl`, `searchPtabDecisions` and `searchStandards`. The seventh is `standaloneSearch`. All seven belong to the connector from DeepIP, an AI patent intelligence platform listed in the Claude marketplace.